Having been verified through one of Anthropic's verification programs, a network-defense vendor may now use Claude Mythos 5.2, which is limited to such organizations. Its platform team must decide which cloud will host the log-analysis product and what to put in the model field.

Claude Mythos 5.2 goes by `claude-mythos-5-2` in four places: the Claude API, Claude Models on Google Cloud (Anthropic managed), Claude Models on Google Cloud (Google managed), and Claude in Microsoft Foundry, where it runs on Anthropic infrastructure. Amazon Bedrock offers the model too, through the `bedrock-runtime` endpoint only and with an inference profile ID such as `global.anthropic.claude-mythos-5-2`. Claude Platform on AWS is listed for Claude Fable 5.2 but is absent from the Claude Mythos 5.2 list, so Bedrock is the listed AWS route.